A logistics engineer named Odile has many AI agents to connect and two candidate designs. In one, agents pass along notices when something happens; in the other, they all write to a common pool of notes. She cannot tell which to pick.

Anthropic's April 10, 2026 post "Multi-agent coordination patterns: Five approaches and when to use them" calls these designs the message bus (agents publish and subscribe to events, and a router delivers them) and shared state (agents read and write a persistent store directly). The post says both support complex multi-agent coordination. The deciding question is whether work flows as discrete events or accumulates into a shared knowledge base. Odile should look at her own workload: separate happenings that each get handled point to the bus, while knowledge that piles up for everyone to use points to the shared store.